**Q: I assumed a custom status line would replace Claude Code's whole footer. The badges are still there, yet `? for shortcuts` has disappeared. Did I break something?**

Nothing is broken. The Claude Code status line, the bar that shows your shell script's output, gets its own row above the built-in footer badges. It doesn't replace those badges, so they stay where they were.

Some footer hints do go away, though. Once a custom status line is configured, Claude Code stops showing certain hints, such as `? for shortcuts` and the `hold space to speak` hint for voice dictation. The expected result is what you are seeing: your script's output on a new row, the built-in badges beneath it, and fewer hints in the footer.